# Questions and answers: scripting cleanup of External Storage

These questions concern scripts that remove External Storage, the buckets an organization registers from its own cloud account through the Claude API's beta `/v1/organizations/external_storage` endpoints.

**Which ID should the script use for AWS storage?**
On Claude Platform on AWS, it should use the bucket ARN, in the form `arn:<partition>:s3:::<bucket_name>`. Responses give that ARN as the storage's `id`, so the script can reuse the returned value.

**What happens if it sends an `estrg_` ID instead?**
If that `estrg_` ID belongs to AWS storage, Claude Platform on AWS answers with HTTP 400 `invalid_storage_arn`. An ID that is neither a bucket ARN nor an `estrg_` ID produces the same error.

**Why was a delete refused with `external_storage_in_use`?**
That HTTP 400 is returned when the storage is `active` or `draining`. The delete did not erase it, and the message says what to do next.

**Can the script assume that such a refusal had no effect?**
It can't when the storage is `draining`, since the refused delete may have started an irreversible removal. The script should call `GET /v1/organizations/external_storage/{external_storage_id}` and read `status.removal_started`. A true value means that deleting again later finishes the removal.

**Why can't some storage be deleted even though it was never attached?**
An Enterprise Frontier Safeguards workspace policy may list it as allowed storage. While a policy does so, the delete fails with HTTP 400 `external_storage_in_workspace_policy`.